Showing live captions in a custom video app on the Zoom Video SDK for Web takes a listener and a switch. The listener is `client.on('caption-message', ...)`, whose payload supplies `text` along with `displayName`. The switch that turns transcription on and off is the transcription client, which the Zoom plugin in anthropics/knowledge-work-plugins obtains with `client.getLiveTranscriptionClient()`.

```javascript
client.on('caption-message', (payload) => {
  console.log(`${payload.displayName}: ${payload.text}`);
});

const transcriptionClient = client.getLiveTranscriptionClient();
await transcriptionClient.startLiveTranscription();
// when captions are no longer wanted
await transcriptionClient.stopLiveTranscription();
```